**Minimum query examples for a generated data skill**

At least 2-3 sample queries per domain is the minimum a generated data analysis skill should contain before it is delivered, and its SQL has to follow the correct syntax for the warehouse's dialect. Listing schemas, for example, is written differently in BigQuery and Snowflake:

```sql
-- BigQuery: List datasets
SELECT schema_name FROM INFORMATION_SCHEMA.SCHEMATA

-- Snowflake: List schemas
SHOW SCHEMAS IN DATABASE my_database
```

Both requirements are on the Quality Checklist of data-context-extractor, a skill in the data plugin of Anthropic's anthropics/knowledge-work-plugins repository.